Before writing any recovery code, the developer of a recipe-scaling kitchen app sketched a second set of classes for past events, assuming they would look different from the live ones that the app's Claude agent emits.

No second set is needed. In the C# SDK for Claude Managed Agents (beta, under `client.Beta`), a session's history comes from `(await client.Beta.Sessions.Events.List(session.ID)).Paginate()`, and its items have the same `.Value` types as the events on the live stream. Pattern matching written for the stream fits the history too:

```csharp
using Anthropic.Models.Beta.Sessions.Events;

await foreach (var item in (await client.Beta.Sessions.Events.List(session.ID)).Paginate())
{
    switch (item.Value)
    {
        case BetaManagedAgentsAgentCustomToolUseEvent call:
            Console.WriteLine($"called {call.Name} ({call.ID})");
            break;
        case BetaManagedAgentsUserCustomToolResultEvent result:
            Console.WriteLine($"answered {result.CustomToolUseID}");
            break;
    }
}
```

Matching types don't mean matching actions. A tool call in the history may already have a result, so a reconnecting client answers only the calls that the whole history shows still waiting.